**Enterprise Frontier Safeguards as a route to Covered Models**

Enterprise Frontier Safeguards (EFS) provides EFS ZDR, a zero data retention arrangement for the Claude API that is in beta. An organization that qualifies for EFS and sets it up can use a Covered Model under that arrangement. Covered Models, which otherwise require 30-day retention, are Claude Fable 5.2, 5.1 and 5, Claude Mythos 5.2, 5.1 and 5, and Claude Opus 5.6. EFS is not a HIPAA-eligible service, and protected health information (PHI) must not be sent to a workspace that uses it.